**Where to put the speed-up text**

An embedded-firmware company has a Claude Opus 5.6 agent whose compile-and-test cycles drag on. A developer pastes Anthropic's reminder for slow commands ("One of your commands was slow. From now on, make slow commands finish sooner.") into the system prompt, since that takes one edit.

Placement changes the result. In Anthropic's testing with Claude Opus 5.6, sending the reminder as a system message during the conversation lowered average time by about 15 percent. Quality stayed similar, and cost rose slightly. The same words in the system prompt saved only about 8 percent.

To get the larger gain, the developer should have the application send the system message whenever a command exceeds 15 seconds, no more than once a minute, and leave each reminder in the history.